**Q: First time contributing to anthropics/anthropic-sdk-ruby. I've cloned it. What do I need to do before I can start working on the code?**

There are two steps. First, install the right Ruby. The repository for the Anthropic SDK for Ruby includes a `.ruby-version` file that names the version to use, and its CONTRIBUTING.md says this file should work with either of two version managers: rbenv, or asdf together with the asdf ruby plugin. Follow your preferred manager's instructions to install that version.

Second, run the setup script:

```bash
$ ./scripts/bootstrap
```

The script installs all the dependencies the repository requires.